A user connecting Evernote to an AI tool may want to know which account the tool acts in and what permissions apply. The answer given is that all activity takes place within the user's own Evernote account and under the permissions the user already has. This claim comes from the Claude marketplace listing for the Evernote plugin, and it describes the Evernote MCP server, the component that links the account to AI tools.